Before a product lets Claude take screenshots, click, and type on a desktop, the people using that product should know the relevant risks and agree to proceed. Disclosure and consent both come ahead of switching the feature on. Anthropic gives this instruction to developers who build with the computer use tool, which carries risks distinct from those of standard API features.